`office_metrics` is the part of the Claude API's List User Activity response (`GET /v1/organizations/analytics/users`) that reports Office Agent activity for a user, broken out by Office product. It holds four objects, `excel`, `outlook`, `powerpoint` and `word`, and every one of them has the type `AnalyticsOfficeProductMetrics`. Organizations on a Claude Enterprise plan can call the endpoint with an API key that has the `read:analytics` scope.